The logs puzzle a retail company's developer: his token service gets hit once for every API call that Claude makes from Slack. He had set tokens to last a week precisely to reduce that traffic.

The long lifetime is the cause. In Claude Tag's federated agent access, an access token from an authorization server isn't cached when its `expires_in` lifetime is longer than a day, so every request goes to the token endpoint. The other extreme has a similar effect: when `expires_in` is missing or shorter than 5 minutes, the token is used for one request only. All of this is current behavior and may change.

To get reuse, he has the server return `expires_in` with a lifetime between 5 minutes and 1 day. A one-hour token, for example, is reused until about five minutes before it expires.